Halfway through creating a credential in the Claude Console, a developer at a dog-grooming franchise looks for a field called "type" and can't find one. She needs a credential for an overnight booking-summary job that nobody watches.

On Claude Platform, the type of a Developer API key follows from the **Linked account** setting chosen at creation:

* **Yourself:** a personal key, for a tool that only you run.
* **A service account:** a service account key, for a shared or unattended workload.
* **Not linked:** a workspace key, which is legacy and isn't recommended for new integrations.

An overnight job is unattended, so if it has to use a key, it should get a service account key, which doesn't stop working when one person leaves. Only organization admins can create service account keys, so unless she is one, she asks an admin.